# How to write a download helper for Claude API files in Java

A small utility method can hide the details of fetching a file with the Anthropic Java SDK. Build it in four steps.

**Step 1: request the file.** Call `client.files().download(...)` with a file ID string such as `"file_abc123"`, or with a params object. The result is a `com.anthropic.core.http.HttpResponse`, which the SDK uses for binary API responses that aren't necessarily parsed as JSON.

**Step 2: open it in try-with-resources**, so that the response is closed when the block ends.

**Step 3: move the bytes.** For a path on disk, `Files.copy` takes `response.body()`, the target path and `StandardCopyOption.REPLACE_EXISTING`, which overwrites any file already there:

```java
static void saveTo(AnthropicClient client, String fileId, String path) throws IOException {
    try (HttpResponse response = client.files().download(fileId)) {
        Files.copy(response.body(), Paths.get(path), StandardCopyOption.REPLACE_EXISTING);
    }
}
```

When the caller supplies its own destination, `response.body().transferTo(...)` accepts any `OutputStream`:

```java
static void writeTo(AnthropicClient client, String fileId, OutputStream out) throws IOException {
    try (HttpResponse response = client.files().download(fileId)) {
        response.body().transferTo(out);
    }
}
```

A caller could pass `Files.newOutputStream(Paths.get(path))` as `out` and reach a file that way as well.

**Step 4: document the hidden failure path.** Both signatures list only `IOException`, which comes from the copying. A failed download request raises a subclass of `AnthropicException`, and because the SDK's exceptions are unchecked, nothing in the signature warns callers about it. State that behavior in the helper's Javadoc.